A solo general counsel knows where her contracts live, knows she wants an Excel file, and would rather state that up front than be asked. The `/corporate-legal:tabular-review` command in the `corporate-legal` plugin (Anthropic's `anthropics/claude-for-legal` repository) has three flags that cover these choices.

`--docs <path>` names where the documents come from: a local folder, a Drive folder ID, or a VDR (virtual data room) path. `--output <xlsx|gsheets|csv>` picks the output format. `--sample <n>` sets how many documents are used for the schema check, the trial run that tests the column definitions, and its default is 5.

```
/corporate-legal:tabular-review --docs ./vdr/02-Contracts/ --output xlsx --sample 3
```

Leaving out `--docs` or `--output` is fine, because the skill then asks the user for the missing answer.